**Letting Claude work directly with your tools**

A morning briefing in Claude Cowork draws on the systems where the day's work lives, such as a calendar, an inbox and team channels. Claude can work with those systems directly, and the user decides the permissions and access it gets. The link is made tool by tool: for every tool Claude should use, the user adds a connector.